**Q: Claude's mid-task. Do I need to wait for it to finish before switching fast mode in Claude Code?**

There's no need to wait. The `/fast [on|off]` command toggles fast mode, and you can use it even while Claude is working:

```
/fast on
/fast off
```

The `on` or `off` argument is optional, and it lets you state explicitly which setting you want. The caveat concerns automation: in non-interactive mode, where you run Claude Code with `-p`, availability of `/fast` is limited, so don't assume a script can toggle it the way an interactive session can.